During a trial of a new research agent, a product manager at a hardware startup wants each web lookup to wait for confirmation before it runs. Once the team is comfortable, he expects to let lookups go through without that step.

The agent is a Claude Managed Agents agent defined by the `anthropic_beta_agent` resource of the Anthropic Terraform provider. The block `tools.agent_toolset_20260401.configs.web_search.permission_policy` controls whether web search tool calls are auto-approved or require confirmation. It is optional and offers three options: `always_allow`, `always_ask` and `auto`. For the trial, his engineer picks `always_ask`:

```terraform
# under tools.agent_toolset_20260401.configs
web_search = {
  permission_policy = { always_ask = {} }
}
```

When the trial ends, the engineer replaces it with `always_allow = {}`. This block applies to the web search tool; `web_fetch` and `write` each have a `permission_policy` of their own.